**Is there a separate parameter for tags on chats and sessions, or do I reuse the project tag one?**

You reuse the same forms with one word swapped. In the Claude usage and cost analytics API (beta, header `analytics-usage-cost-2026-08-24`), write `claude_apps` where you'd write `claude_project` to include chat and session tags. The first line groups, and the second filters:

```
group_by[]=tags.claude_apps[cost_code]
tags[claude_apps][cost_code][]=CC-4410
```

A filter's keys and values are part of the URL, so they can appear in request logs. Grouping by the tag keeps the value out of the URL, though the key is still there.

The project tag rules for keys and values carry over: values are case-sensitive and keys aren't, and a request can filter by up to 20 tag values. A parent organization's key gets a `400` error for these tags.